**I'm embedding sandbox-runtime as a library. If the host has an old bwrap, the dependency check rejects it, right?**

It does not reject it. In Anthropic Sandbox Runtime (`srt`), `checkDependencies()` runs `bwrap --version`, and when bubblewrap is older than 0.5.0 it returns a warning that names the version it found. That result is a warning, not a refusal. The version command runs once for each path of `bwrap`, and the answer, or the fact that there was none, is kept for the life of the process. The 0.5.0 threshold matters because an older bubblewrap cannot apply a `denyRead` entry or credential mask to a path that is not a regular file.